The top-level `comments_status` field in a Security posture response from the Compliance API (`GET /v1/compliance/organizations/{organization_id}/security_posture`) says how a client should interpret an attestation whose `comment` is `null`. An attestation is a person's recorded statement about a security control. The schema defines `not_permitted`, `requires_organization_key`, `available`, `not_enabled` and `unavailable`. That list is open to additions, and a client that meets a value outside it should handle the value as `unavailable`.